**Shared Links, File Requests and File Content in the Dropbox Plugin for Claude: A Comparison**

The Dropbox plugin for Claude, available through the Claude plugin marketplace, handles several tasks that move content into or out of a Dropbox account. Shared links, file requests and the read-and-save features serve different ends, and the plugin's listing attaches different actions and conditions to each.

| Feature | Purpose | Actions the plugin supports | Stated condition |
|---|---|---|---|
| Shared links | Sharing Dropbox content by link | Inspect, create or reuse | After confirmation |
| File requests | Collecting uploads | Create and inspect | None stated |
| Reading | Working with what a file says | Read and summarize | Supported file content |
| Saving | Keeping what Claude produces | Save generated content and outputs directly back to Dropbox | None stated |

Shared links and file requests point in opposite directions. A shared link gives out content that is already in Dropbox, as in the listing's example "Create a shared link for the Launch folder." A file request gathers material in, as in "Create a Dropbox file request for vendor invoices." Both can be created and inspected through the plugin. Reuse is listed for shared links, and those link actions take place after confirmation.

Reading and saving form a second pair. Claude can read a file and produce a summary when the content is of a supported kind, and material that Claude generates can be written straight to Dropbox. Saving stores Claude's own output, while a file request collects uploads.